**Claude Code is already installed under my login on the VM. Can the Agent Proxy reuse that copy?**

Give it a separate one. The self-hosted Agent Proxy (public beta) needs Claude Code v2.1.352 or later, installed with the native installer for the `agent-proxy` account alone and used only for the proxy. After confirming that `sudo -l` lists `use_pty`, run this from your own login on Debian or Ubuntu:

```bash
sudo -u agent-proxy -H bash -c 'curl -fsSL https://claude.ai/install.sh | bash'
```

The installer takes the `latest` channel by default. With `/var/lib/agent-proxy` as the account's home folder, its `claude` is `/var/lib/agent-proxy/.local/bin/claude`, and later setup commands use that path.